Six staff members contribute to a charity's newsletter, and its editor, Mr. Oyelaran, spends hours reconciling "50%" with "50 percent" and "3:00 PM" with "15:00". He wants to know which decisions to write down once.

The brand-review skill in Anthropic's Marketing plugin lists grammar and mechanics choices that a style guide should document and enforce consistently:

- Oxford comma: yes or no
- Headings: sentence case or title case
- Contractions: use or avoid
- Em dash spacing: no spaces or spaces
- Numbers: spell out 1-9 with numerals for 10+, or always numerals
- Percent: "%" or "percent"
- Date format, such as Month DD, YYYY or DD/MM/YYYY
- Time: 12-hour or 24-hour
- Lists: periods or no periods on fragments

The skill presents these as options, so Mr. Oyelaran picks one for each and holds every contributor to it.